# Questions and answers: automating Claude Code with the Agent SDK

**Is the Agent SDK a different engine from Claude Code?**
No. It offers the tools, agent loop, and context management that power Claude Code itself.

**Should I use the CLI or a language package?**
The CLI, invoked as `claude -p`, suits scripts and CI/CD. The Python and TypeScript packages are for full programmatic control, and they provide structured outputs, tool approval callbacks, and native message objects.

**Which options usually accompany `-p`?**
`--continue` picks up a conversation, `--allowedTools` approves tools automatically, and `--output-format` gives structured output. An example with auto-approved tools:

```bash
claude -p "Find and fix the bug in auth.py" --allowedTools "Read,Edit,Bash"
```

**Does every CLI option work with `-p`?**
Not all of them do. Combining `-p` with `--bg` produces an error that names the conflict, and so does combining it with `--cloud` plus a task description.

**Can `-p` and `--cloud` ever be used together?**
Yes, when `--cloud` is given a session ID. Claude Code then queues a message into that cloud session and exits.

**Is there a preferred mode for automation?**
For scripted and SDK calls that don't need hooks, the recommendation is `--bare`, which starts faster by skipping auto-discovery of configuration such as hooks, skills, and MCP servers. It is opt-in for now and will become the default for `-p` in a future release.